`anthropic_beta_workspace` can't be reached from `anthropic_workspace` with a `moved` block. In an Anthropic Terraform provider configuration, `moved` changes a resource's address without archiving the resource, but it has no ability to change the resource's type. Attempting it halts the plan with this error:

```text
Unable to Move Resource State
```

To convert a workspace, use the steps on the `anthropic_beta_workspace` reference page of the Terraform Registry.